**Can't remove a Slack channel via the Claude Tag API. 400, `slack_channel_enabled`. I never turned Claude on in that channel.**

The setting can be inherited. The Claude Tag API (beta, Claude Enterprise only) returns this code when you try to remove a channel where Claude is on, whether through the channel's own setting or an inherited one:

```text
id: Claude is on in this channel; set `enabled` to false on the channel and then remove it
```

Set `enabled` to false on the channel itself, then send the removal again. Organizations under a restricted compliance configuration, such as zero data retention, are the exception and can remove a channel with Claude still on.